# The research-synthesis skill in Anthropic's Design plugin

User research produces raw material: transcripts, survey rows, complaints and reviews. Synthesis is the step that turns this material into findings a team can act on. Anthropic's Design plugin includes a skill for that step, named research-synthesis. It lives in the GitHub repository anthropics/knowledge-work-plugins, in the file `design/skills/research-synthesis/SKILL.md`. The plugin is primarily designed for Cowork, Anthropic's agentic desktop application, and also works in Claude Code.

The skill's stated job is to synthesize user research into themes, insights and recommendations. It is meant for cases where data needs to be distilled into patterns, user segments and prioritized next steps.

Six kinds of input are accepted:

- interview transcripts or notes
- survey results, as CSV or pasted data
- usability test recordings or notes
- support tickets or feedback
- NPS/CSAT responses (Net Promoter Score and customer satisfaction ratings)
- app store reviews

Other parts of the research process belong to a different skill. For research methods, interview guides and analysis frameworks, research-synthesis refers the reader to the separate user-research skill.

Three tips accompany the skill. The first is to include raw quotes, on the grounds that direct participant quotes make insights credible and memorable. The second is to keep observations apart from interpretations. The third is to quantify where possible.